A `claude plugin validate` run with `--strict` fails on Claude Code versions earlier than v2.1.281 when `plugin.json` includes fields meant for the listing in Anthropic's directory, because those versions give each an `Unknown field` warning. Version v2.1.281 and later don't treat them as unknown in the manifest. Moving them to the marketplace entry is no fix: validation reports them as unknown there, and `plugin.json` is the only place they belong. The fields in question are `icon`, `documentationUrl`, `supportUrl`, `privacyPolicyUrl`, and `termsOfServiceUrl`.